**We run Claude Opus 4.7 and Claude Haiku 5.5 through Amazon Bedrock's `bedrock-runtime` endpoint. Are both covered for the streaming status lines during thinking?**

Both are. The feature is called thinking titles, and on `bedrock-runtime` it is in beta on the Messages API for these models:

- **Fable:** Claude Fable 5.2, 5.1 and 5
- **Mythos:** Claude Mythos 5.2 and 5.1
- **Opus:** Claude Opus 5.6, 5.5, 5, 4.8 and 4.7
- **Sonnet:** Claude Sonnet 5.6, 5.5 and 5
- **Haiku:** Claude Haiku 5.5

Stream the request, use `"titles"` for `thinking.display`, and send the `thinking-display-titles-2026-12-01` beta header. Four older models (Claude Opus 4.6, Opus 4.5, Sonnet 4.6 and Haiku 4.5) are also in beta on this endpoint, but they might answer that header with a 400 error.